A film production scheduler wants a small ticker under its chat box, showing a brief note each time the agent checks crew calendars or location permits. The developer has been sketching a second model call that would condense tool logs into those notes.

With Claude Fable 5.2 on the Claude API, the model already writes progress updates between tool calls, saying what it found and what comes next. They travel in `thinking` blocks that are blank under the default `thinking.display` of `"omitted"`. To get a short summary of each update, set this under `thinking`:

```text
display: "updates"
```

The `"updates"` value is in beta, so the request must carry the beta header `thinking-display-updates-2026-08-18`. The ticker then takes its content from the `thinking` blocks between tool calls, showing only the ones that contain text.